**Design note: Cowork capabilities before and after the move to unified Claude (Enterprise custom roles)**

Custom roles in Claude Enterprise offer three switches related to Claude Cowork. Cowork grants access to the product itself. "Cowork in the cloud" moves tasks from the member's own computer to Anthropic's infrastructure, so that they can keep running across desktop, web, and mobile. "Chat and Cowork unified" admits members to the new unified Claude experience, in which chat and Cowork are combined.

Some organizations have a deprecation date for the separate chat and Cowork experience. The date appears in the email sent to the organization's admins. Once it passes, those three switches are no longer separate role capabilities, and Chat becomes the deciding one. Any custom role member who has Chat in at least one role gets unified Claude with its agentic capabilities. This holds even where "Chat and Cowork unified" or "Code execution and file creation" had been turned off.

The default for Chat matters here. Chat is enabled on all custom roles, including those created before the capability existed, unless an administrator toggles it off while editing the role.

After the date, a role design has two options for restriction. To keep a member off unified Claude, remove Chat from all of their custom roles, which also removes their chat access entirely. Alternatively, leave Chat on and use the role to limit connectors, scheduled tasks, Computer access, and Claude in Chrome, all of which custom roles can still control.